A product designer complains that in her team's chat prototype, a conversation looks one way while it streams and slightly different after a refresh, with the per-turn statistics missing. The cause is two rendering paths, one for saved history and one for live messages.

The road trip planner quickstart in anthropics/claude-quickstarts, built on a Claude Managed Agents session, avoids that split. It has one fold, a function in `src/lib/transcript.ts` that reduces the session's event array to renderable turns. The same fold runs over hydrated history (the event log fetched on connect) and over the live event array that grows as the stream delivers events.

Since both inputs pass through identical code, a reload renders what streaming rendered, turn stats included.